The co-owner of an online chess coaching service wants one trusted engineer to handle keys, billing details and the member list, and also to script those member changes. She wonders whether he needs several roles stacked together.

In a Claude Console organization, the single role `admin` covers it. Of the five organization-level roles, `admin` alone can manage users, and it includes everything that `user`, `claude_code_user`, `developer` and `billing` allow: playground, Claude Code, API key management and billing details.

The same role unlocks two credentials for the Admin API, which is the programmatic way to manage the organization. Only members with the admin role can provision a Console Admin API key, the kind starting with `sk-ant-admin...`. A user also needs the admin role to obtain an access token with the `org:admin` scope. Claude Enterprise organizations use a different role set.